**Questions and answers about the Claude Tag Configure page**

**What is the Configure page?**
It is the page where the Claude Tag features that shape Claude's work in a channel are visible and can be managed.

**How do I open it?**
Use the Configure link that appears under any Claude reply.

**Is there one page for all channels?**
No. Each channel has a Configure page of its own.

**Who can open it?**
Any full member of the channel can, provided that they are signed in to the organization's Claude account.

**Can everyone who opens it change everything?**
Not necessarily. The changes available to you depend on how your organization has set it up.

**Which features does it cover, and what does each teach Claude?**
- Routines teach Claude when to begin work without being asked.
- Untagged replies teach Claude when acting on its own initiative is appropriate.
- Memory and channel instructions carry corrections, which teach Claude how the team thinks.
- Connections show Claude the tools the team uses and the information at hand.

**What do the features do in combination?**
They give Claude the team's context and let colleagues shape what Claude does. They also keep Claude working toward a goal over weeks, so its work is not confined to a single request.